**Catching up on a run you weren't watching**

An application that was not connected while a workflow run progressed can still recover its history in Claude Managed Agents (beta): listing the session's events returns what the run, an execution of an agent-written workflow program, reported. Waiting for a webhook would not work, since these events don't fire one. For live updates, read the primary thread's stream, which is the session's event stream. The events involved are the run events, whose types begin with `workflow_run.`.